**Status 400 on batch results and the on-hold code**

A download of Message Batch results from the Claude API can be answered with HTTP 400 in place of the `.jsonl` stream. To identify the specific code, read `error.details.error_code` in the response body of `GET /v1/messages/batches/{message_batch_id}/results`. Among the values that Retrieve Message Batch results can put in that field is `organization_on_hold`. Because the endpoint's other two listed codes also use 400, match on the field's value to recognize this one.